**The "Link your Claude organization" button**

The "Link your Claude organization" button starts customer approval for Linked billing, the beta Claude Platform OAuth feature that bills Claude API requests to a customer's Claude organization. Add it to the part of your product where customers manage billing or integrations. Its HTML, colors, and logo come ready to copy. A click goes to your back end, which sends a pushed authorization request to `auth.claude.com` and redirects the browser to the approval page.